An export script at an insurance broker has been reading claude.ai chats from a Claude Enterprise organization for months. The developer now wants it to remove old chats too and assumes that a key able to read content can also erase it.

In the Compliance API, these are separate permissions, called scopes. `read:compliance_user_data` covers retrieval. The Delete chat, Delete file, Delete project document and Delete project endpoints all require `delete:compliance_user_data`, which is granted separately from the read scope when the Compliance Access Key is created.

The script therefore needs a Compliance Access Key (`sk-ant-api01-...`) created in claude.ai with the delete scope granted. An Admin API key (`sk-ant-admin01-...`) is no substitute, because calls to the chat, file, project and attachment endpoints with one return 403 Forbidden.